Priya, a bioinformatics postdoc, is clearing out the Ubuntu setup she runs under Windows Subsystem for Linux (WSL) and wants the old Claude Science desktop app gone. That app has closed, and Claude Science is now in Claude. For the Linux version under WSL, she runs the removal commands in the Ubuntu terminal, first stopping the app and then deleting its command:

```bash
claude-science stop
rm ~/.local/bin/claude-science
```

If she had installed it elsewhere, `command -v claude-science` would show where. These steps leave her data folder in place. To remove the data too, she first adds her work to Claude at claude.ai/move-claude-science and only then deletes `~/.claude-science`. Deleting that folder removes all projects, artifacts, conversation history, environments and settings, and the app can't get the folder back from her Claude account. She can't reinstall afterward, because the app is no longer offered for download.